**Customers who apply to Anthropic directly: no list, no marks**

Direct application is the arrangement in which a platform's customers apply to Anthropic themselves for Enterprise Frontier Safeguards (EFS). Under it, the platform doesn't get the EFS eligibility list and doesn't mark customers as eligible. A request for the newest list version returns a 404 error, and a request to mark a customer returns a 403 error. Both responses are expected and need no fix.